**Dropped the `files-api-2025-04-14` header and now my file listing loop 400s on `after_id`. What changed?**

Pagination in Claude's Files API depends on that header. With it, a list response is `{ data, has_more, first_id, last_id }` and you move through results using `before_id` and `after_id`. Without it, the response is `{ data, next_page }`, and those two old cursors return a 400 error.

Rewrite the loop to take `next_page` from each response and send it back as the `page` query parameter, or use the SDK's auto-pagination helpers. If you only need to check known files, pass up to 100 IDs as `ids[]` in place of paging. In the Python SDK, the first page comes from:

```python
files = client.files.list()
```